**Q: I assume I have to memorize slash commands to get any sales or marketing help out of Claude for Small Business?**

You don't. The Claude for Small Business plugin accepts growth requests written in ordinary language as well as commands. Its listing gives three examples of things to ask Claude: "turn this into a proposal," "plan next week's content," and "win back customers who stopped buying." Commands such as `/grow-pipeline` exist too, but describing the job in plain English is an equally supported way to start the work.